**A new plugin connected while the assistant turn was paused on a server-tool result. Can I announce its tool right then?**

Wait until the turn has been resumed. Immediately after a paused assistant turn that ends in a server-tool result, the Claude API accepts a `role: "system"` message that holds only text, but it returns a 400 for one that carries a tool change, meaning a `tool_addition` or `tool_removal` block (beta `mid-conversation-tool-changes-2026-07-01`). A tool-change message must come after a user message, and the `tool_result` turn counts as one. So resume the paused turn first, then append the announcement at the next point where a user message precedes it.